**To keep the scope list short, can I select only the write and delete ones?** *My automation reads the current state before it changes anything.*

That would leave out the reads. On an Enterprise Admin API key, write and delete scopes don't cover read endpoints, with one exception: `write:ip_allowlist`.

Select the read scope alongside each write scope you use. A key with `write:plugins` can upload plugins, choose which version members are served, and change installation settings, but it needs `read:plugins` to call the Plugins API read endpoints. The same rule applies elsewhere: `write:spend_limits` needs `read:spend_limits` for reads, and `delete:compliance_user_data` grants no read access either. An automation that checks before it changes needs both halves.